An undisclosed foreign qualification, a dissolved entity, a jurisdictional re-domestication, or international filings handled by a local agent can each make an entity's real footprint diverge from the `CLAUDE.md` file in Anthropic's corporate-legal plugin. Where that happens, computed deadlines may not hold as written, and the registered agent or local counsel for the jurisdiction should confirm them. The reason is that deadlines are calculated from each entity's recorded state or country of formation or qualification, the jurisdiction assumption built into the entity-compliance tracker.